**Every AI answer I get about my project reads like a textbook summary, and I have to re-explain my research each time. Is that covered anywhere?**

Yes, in the Claude Academy course AI Fluency for Scientists (beta), under "Give AI the context and goals it needs." The starting point is that AIs tend to answer generically unless they have context about your work. You learn what an AI needs to know in order to be helpful, and how to make that context persist from one session to the next. By the end of that part you have an AI that already knows your research, your methods and your goals, along with five experiments to try with it.